About forty lines of code are enough to show on-demand skill loading for a harness that lacks it. The system prompt carries the skills' names and descriptions, and a tool called `load_skill` returns a skill's body when the agent asks. The example is `templates/skill_loader.py`, which the fold step of Anthropic's single-agent-loop-kit points to when wiring a folded subagent into the main agent.